A real-estate listings site tests its Claude-powered description writer on sixty properties. The results sheet looks like great news: `cost_usd` reads `$0.00` on every row. The developer briefly wonders whether the test ran free.

In eval output for a Claude application (the per-case results from running test inputs through the app), such values are almost never real measurements. The warning signs are a `cost_usd` of `$0.00`, a `latency_s` of `0.0`, an empty `usage` (the token counts from the API call), or any metric that is a flat constant across all cases. The usual causes are a field-name mismatch, a silent lookup failure, or a default that papered over an exception. A zero in a column that should never be zero is a bug in the runner, the script that executes the cases. The developer looks for those three causes and withholds the sheet.